**What `content_block_stop` does and doesn't tell you**

`content_block_stop` is the streaming event that closes a content block in a Claude API response. On the `tool_use` block of a strict tool (one defined with `strict: true`), it shows that the block closed and gives no permission to execute the call. Should the stream go on to finish with an `error` event, or with a stop reason that isn't `tool_use`, the closed block is still unsafe to run.